A hiking-planner app lets users turn off live forecasts mid-chat, and its Python code deletes the weather tool from `tools`, losing the prompt cache each time. Mid-conversation tool changes, a Messages API beta on models that support mid-conversation system messages, withdraw the tool by name instead. On the Claude API, the request sends the `inline-tools-2026-09-15` beta header and appends a system message holding a `tool_removal` block after the user turn.

```python
client = anthropic.Anthropic()

response = client.beta.messages.create(
    model="claude-opus-5-6",
    max_tokens=1024,
    betas=["inline-tools-2026-09-15"],
    tools=[
        {
            "name": "get_weather",
            "description": "Get the current weather for a location.",
            "input_schema": {
                "type": "object",
                "properties": {
                    "location": {"type": "string", "description": "City name"},
                },
                "required": ["location"],
            },
        },
    ],
    messages=[
        {"role": "user", "content": "Say OK."},
        {
            "role": "system",
            "content": [
                {
                    "type": "tool_removal",
                    "tool": {"type": "tool_reference", "name": "get_weather"},
                },
            ],
        },
    ],
)
```

`get_weather` is withdrawn from that point on. Because `tools` and the earlier turns remain byte-identical, the cache still hits.